**Q: Am I right that Anthropic's Founder's Playbook lets you leave the Idea stage on the strength of conversations with people, before you've built anything?**

Yes, that is how the guide sets it up. In Anthropic's Founder's Playbook for AI-native startups, the exit condition of the Idea stage is finding problem-solution fit. The guide defines this as qualitative evidence that you are solving a real problem for real people, and it says the evidence comes primarily from real human conversations. The sequence matters as well: you establish that evidence before you start building the thing that solves the problem.